**Why an install by name alone can miss a newly listed plugin**

A plugin recently added to a marketplace may be absent from the catalog that Claude Code has cached locally. When you leave the marketplace off the plugin name, the shell route never updates those catalogs: that is `claude plugin install name`. The session route, `/plugin install name`, does try a refresh, but it waits until the first lookup has found nothing and it touches only marketplaces with auto-update turned on.